When a payer's data is onboarded into the fraud-detection skill in anthropics/healthcare, information about the covered people does not come out of the claims themselves. LOAD-CLAIMS.md, the skill's guide for mapping raw payer data into its canonical schema, directs that this beneficiary data be taken from the payer's member master / 834 enrollment feed. That feed supplies two of the schema's six tables: `members`, with one row per person, and `enrollment`, the coverage timeline.